**What goes in an MCP Inspector load scenario file?**

*First time writing one for `--load-scenario`. What's the shape, and which fields can I skip?*

The file is JSON: either an object with a `steps` array or a bare array of steps.

```json
{
  "steps": [
    { "name": "search", "method": "tools/call", "tool": "search", "args": { "query": "mcp" }, "weight": 7 },
    { "method": "resources/read", "uri": "docs://readme", "weight": 2 }
  ]
}
```

Every step needs a `method` (`tools/call`, `resources/read` or `prompts/get`) and the thing it calls, given as `tool`, `uri` or `prompt`. The optional fields are `args` (for tools and prompts), `meta` (the request's `_meta`), `weight` (a positive number that defaults to `1`) and `name`. Any other key is an error.